EFS belongs in a new organization when a company has both a Business Associate Agreement (BAA) with Anthropic and Legacy Zero Data Retention (ZDR). Enterprise Frontier Safeguards is Anthropic's beta ZDR offering for Claude's most capable models. A company in this position should not confirm that its current organization is free of protected health information (PHI). That warning applies to both channels, the Verification Portal and the account team.